`GIT_ALLOW_PROTOCOL` is `https:http:ssh` in the `checkout` and `post-session` hooks of a Claude Code self-hosted runner on v2.1.280 or later, unless you set it in the runner's environment. Any clone, fetch or push from those hooks that uses a local path, a `file://` URL or a `git://` URL fails with one of these errors:

```text
fatal: transport 'file' not allowed
fatal: transport 'git' not allowed
```

Self-hosted environments are in public beta on Team and Enterprise plans.